A key or bucket can sit in a Google Cloud project whose ownership the organization has not proved. The Claude API beta reports this with a 400 response whose message names the relevant field. Callers can recognize the case by the error code `gcp_project_not_verified`, whose details type is called `BetaGCPProjectNotVerifiedErrorDetails`.